An experiment is planned for a trivia-question writer: half of the calls to Claude Opus 5.6 will ask for reasoning, and the other half will leave that field out as a "no reasoning" control group.

The two groups would be the same. Adaptive thinking is the Claude API default on Opus 5+ and Sonnet 5+, so a request to those models without a `thinking` field behaves like one with `thinking: {type: "adaptive"}`. In the TypeScript SDK, these calls are equivalent:

```typescript
client.messages.stream({
  model: "claude-opus-5-6",
  max_tokens: 64000,
  messages: [{ role: "user", content: "Write a geography question" }],
});

client.messages.stream({
  model: "claude-opus-5-6",
  max_tokens: 64000,
  thinking: { type: "adaptive" },
  messages: [{ role: "user", content: "Write a geography question" }],
});
```

Sending `disabled` would not create a control group either. Claude Opus 5.6, Claude Sonnet 5.6 and Claude Opus 5.5 answer both `disabled` and `budget_tokens` with a 400.